**`SDKAssistantMessage` (TypeScript Agent SDK)**

`SDKAssistantMessage` is the assistant response message in the TypeScript Agent SDK. Besides `type: "assistant"`, four fields are required and ten are optional. Its `message` field is a `BetaMessage` from the Anthropic SDK, which includes fields such as `id`, `content`, `model`, `stop_reason` and `usage`.

```typescript
type SDKAssistantMessage = {
  type: "assistant";
  uuid: UUID;
  session_id: string;
  message: BetaMessage; // From Anthropic SDK
  parent_tool_use_id: string | null;
  error?: SDKAssistantMessageError;
  aborted?: true;
  agent_id?: string;
  timestamp?: string;
  context_usage?: SDKContextUsage;
  usage_report?: SDKUsageReport;
  user_message_uuid?: string;
  user_message_uuids?: string[];
  resume_reason?: string;
  supersedes?: UUID[];
};
```